Three headline figures get stat tiles on the month-end HTML page: revenue, margin percent and the midpoint of the 30-day forecast, with comparisons carried in context lines. A separate panel holds the 30/60/90-day forecast, and the last element is the open-items checklist. Claude is told to build the page this way by close-month, the books-closing skill in the Small Business plugin from Anthropic.